# Design note: one wrapper for agents, environments and sessions

Our TypeScript service wraps three beta resources of the Anthropic TypeScript SDK: `client.beta.agents`, `client.beta.environments` and `client.beta.sessions`. All three expose `create`, `retrieve`, `update` and `list` with parallel signatures, so one interface can cover them.

`create({ ...params })` posts to the collection path: /v1/agents, /v1/environments or /v1/sessions. `list({ ...params })` sends GET to that same collection path. `retrieve` and `update` take the resource's ID first (`agentID`, `environmentID` or `sessionID`), followed by `{ ...params }`, and address /v1/agents/{agent_id}, /v1/environments/{environment_id} or /v1/sessions/{session_id}. Retrieval is a GET, and updates use POST rather than PUT or PATCH.

The wrapper needs two type parameters per resource:

| Resource | `create`, `retrieve`, `update` | `list` |
|---|---|---|
| Agents | `BetaManagedAgentsAgent` | `BetaManagedAgentsAgentsPageCursor` |
| Environments | `BetaEnvironment` | `BetaEnvironmentsPageCursor` |
| Sessions | `BetaManagedAgentsSession` | `BetaManagedAgentsSessionsBidirectionalPageCursor` |

We spell these names out instead of deriving them from a template. Agent and session types begin with `BetaManagedAgents`, while these environment types begin with `BetaEnvironment`, and only the session list type includes `Bidirectional`.

Version listing is an agent-only addition to the wrapper:

```ts
const versions = await client.beta.agents.versions.list(agentID, { ...params });
```

That call, in which `params` is the method's parameter object, sends GET /v1/agents/{agent_id}/versions. Its result is a `BetaManagedAgentsAgentsPageCursor`, so it reuses the list type already declared for agents and adds no new type to the design.